One reference image for the subject's identity, and typically 1 to 3 for a product or prop, matching however many angles the user supplied: this is the allocation Claude checks before generating an image or video with the QuickDesign CLI. According to the skill, passing the same avatar twice does not strengthen identity and only confuses the model, while each product angle carries information the others lack. The allocation comes from the checklist that ends the multi-reference pattern guide of the QuickDesign skill, hosted in anthropics/claude-plugins-community.